Translating a Python token counting script into a shell command raises the question of what replaces the file read. With the Anthropic Python SDK, the message for a Claude token count is `{"role": "user", "content": open("CLAUDE.md").read()}`. In the `ant` CLI, the file path goes into the message content with an `@` in front, inside the `--message` argument of `ant messages count-tokens`:

```sh
ant messages count-tokens --model claude-opus-5-6 --message '{role: user, content: "@./CLAUDE.md"}' --transform input_tokens -r
```